**Should I always create a fresh `cma-trusted-ca` ConfigMap to trust our private CA? Self-hosted Claude Managed Agents, Kubernetes.**

Only when no trusted-CA ConfigMap is configured yet. Look in the server values file for `server.trustedCA.configMapName`.

If it's already set, add your certificate authority's certificate to the `ca.pem` of the ConfigMap it names. If it isn't set, give it the value `cma-trusted-ca`, save the authority's certificate as `ca.pem`, and create the ConfigMap:

```bash
kubectl -n cma-server create configmap cma-trusted-ca --from-file=ca.pem
```

Finish this step before you allow the Model Context Protocol (MCP) host whose certificate that authority signed. Then add the host to the allowlist and apply that change.